# Why a working MCP tunnel can hide a failed CA replacement

Two certificates matter in a Claude Enterprise MCP tunnel: the server certificate that the proxy serves, and the certificate authority (CA) that signed it. A daily renewal exists for the server certificate. The CA gets no such treatment, because the tunnel stack never renews it and requests fail when it expires. Operators replace it before its expiry date, or more than 90 days before if they supplied the CA and its key.

When the setup component created the CA, replacement involves deleting it and rerunning setup. Should setup fail, little changes on the surface. The proxy goes on serving the certificate that it already has until that certificate expires, and the daily renewal reports the problem only 30 days before then. A setup error therefore has to be corrected, and setup run again, before the operator moves on.

Explicit signals replace guesswork. On Docker Compose, setup runs from the deployment directory, with the setup token read into an exported `API_TOKEN`:

```bash
docker compose run --rm -T -e API_TOKEN setup </dev/null
```

A good run ends its log with `init completed successfully`, having written its CA and the server certificate to `data/`. A CA already in `data/` is kept.

The second signal is the check that the stored CA signed the stored server certificate. Only `OK` permits continuing, and any other result means that nothing gets revoked.

One failure has its own recovery path. If setup stopped because the tunnel reached its limit of two certificates, the procedure is not begun afresh. The operator makes room and resumes at **Run setup**, using the old fingerprint recorded earlier.